**Q: Only two of our people can't get into Claude through Ping SSO. Do I really need to touch the attribute mapping for everyone?**

Probably not. On Claude Enterprise plans and Console organizations with SCIM provisioning, the scope of an email mismatch tells you where to look. When most or all provisioned people share the same email format mismatch, the problem is systemic and the fix is in your IdP's SCIM attribute mapping. With one or two people, the cause is likely specific to those accounts, so check their profiles directly. In PingOne, go to Identities → Users → [User] and compare the Username and Email values. In PingFederate with LDAP, compare `mail`, `userPrincipalName`, `sAMAccountName` and any other attributes that your adapter mapping uses.